Hand-built HTTP calls keep failing for a C# developer who is adding recipe scaling to a bakery's ordering system. The company wants Google to operate the models and to bill them as Agent Platform usage, which describes Claude Models on Google Cloud (Google managed). He has been placing `model` in the request body, but this offering expects `model` in the URL and `anthropic_version` in the body.

The path to a first request on Claude Models on Google Cloud (Google managed) has two steps: install an SDK, then send the request. Both are described at https://platform.claude.com/docs/en/build-with-claude/claude-models-on-google-cloud/google-managed.

He installs the Anthropic SDK for C#, whose client for this offering is `AnthropicVertexClient`. It works with Google Cloud credentials, including Application Default Credentials. His project also needs the Agent Platform API (`aiplatform.googleapis.com`) enabled. No Anthropic organization is involved in the Google managed offering.